To stop an Anthropic OpenTelemetry destination from exporting prompts, responses, and tool inputs and outputs, deleting the line from your Terraform configuration is not enough. The stored value survives the deletion, and a destination in `content` mode carries on sending content in its spans. You must write `content_mode = "metadata_only"` yourself. This behavior belongs to `traces.content_mode` on the `anthropic_telemetry_destination` resource of the Anthropic Terraform provider.

```terraform
resource "anthropic_telemetry_destination" "example_telemetry_destination" {
  endpoint_url = "https://gateway.example.com"
  workspaces   = { all = {} }
  traces       = { content_mode = "metadata_only" }
}
```